**What counts as a memory conflict, and who resolves it?**

*Just starting with memory stores in Claude Managed Agents (beta) on self-hosted sandboxes. Several sessions share one store. When is something a "conflict", and do I have to write merge code?*

A conflict is a single memory that changed in both places since the previous sync: in the store and in the sandbox. Deleting counts as changing, so an edit on one side and a deletion on the other also qualifies.

For a store attached with `access: "read_write"`, the worker (your process that syncs sandbox files with the store) resolves it at the next sync, with fixed outcomes. If the store's memory changed, its version wins over a local edit or deletion. If the store's memory was deleted while the local file changed, the worker recreates the memory from the file.